**My app isn't a coding agent, but answer quality really matters. What's the lowest effort I can sensibly use with Claude Opus 4.8?**

Treat `high` as the floor. For most intelligence-sensitive use cases, meaning work where the quality of the model's reasoning matters, Claude Opus 4.8 should run at a minimum of `high` effort. Effort is the parameter that tunes intelligence against token spend, and `high` is the level that balances the two. The levels below it serve other goals. `medium` reduces token usage for cost-sensitive work while giving up some intelligence, and `low` is reserved for short, scoped tasks and latency-sensitive workloads that are not intelligence-sensitive. Going above `high` remains an option, and experimenting with levels helps you tune the result.